**`client.sessions` isn't where I find the event methods in Python. Where do they live for Claude Managed Agents, and what beta flag applies?**

Look under the beta namespace. The Python SDK puts the session event methods at `client.beta.sessions.events`, where you have `stream`, `send` and `list`:

```python
history = client.beta.sessions.events.list(session.id)
```

The beta header for the Claude Managed Agents session event stream is `managed-agents-2026-04-01`. Beta status applies on all four platforms that offer the feature: the Claude API, Amazon Bedrock, Claude Platform on AWS, and Claude Models on Google Cloud (Anthropic managed).